**How to keep a prompt cache warm on Claude Fable 5.2 with `max_tokens: 0`**

On Claude Fable 5.2, Claude Fable 5.1, Claude Mythos 5.2 and Claude Mythos 5.1, an idle conversation can keep its cached prefix through a keep-alive request, without paying the 2× write price of the 1-hour TTL (time to live).

1. **Leave the TTL at its default.** Mark the prefix with the 5-minute form:

```json
"cache_control": {"type": "ephemeral"}
```

2. **Record when each request starts.** An entry's lifetime counts from the start of the request that last wrote or read it, so generation time uses it up. After a 4-minute response, only about 1 minute remains.

3. **While idle, re-send the previous request shortly before expiry**, with this setting:

```json
"max_tokens": 0
```

The repeat reads the entry, and any cache read resets the timer at no extra cost. You are billed for one cheap cache read and for no output tokens.

4. **Turn streaming off for this call.** `max_tokens: 0` is rejected together with `stream: true`. An application that normally streams loses nothing here, because streaming only concerns how the response is delivered and is not part of the cached prefix.

5. **Check that the request is eligible.** A keep-alive is subject to the same rejected combinations as cache pre-warming. Three of them can come up on these models: `stream: true`, structured outputs and Message Batches. Forced `tool_choice` and `thinking.type: "enabled"` need no separate check, because Claude Fable 5.2 / 5.1 and Claude Mythos 5.2 / 5.1 already answer them with a 400 error.

Repeat step 3 for as long as the pause lasts, timing each keep-alive from the start of the one before it.